`/commercial-legal:matter-workspace close <slug>` archives a matter in the commercial-legal plugin of Anthropic's claude-for-legal repository. It moves the matter's folder from `matters/<slug>/` to `matters/_archived/<slug>/` and logs the close date in `history.md`, the matter's dated log. The subcommand never deletes anything. Archiving is not deletion, and closed matters remain readable for retention and conflicts purposes.